Sprinklers on a golf course are driven by an agent that asks the club's own controller to run a watering cycle. A groundskeeper halts the agent midway. The session stream then shows an error result for that request, though the controller never sent one, and the water keeps flowing.

In a Claude Managed Agents session with async tools (beta, header `managed-agents-2026-04-01`), your application isn't the only origin of error results. One appears when the server closes a call, and an interrupt is one occasion for that. A denied call receives an error result as well, as does a built-in or MCP call that fails.

Ending the watering cycle is the club's job. When a call's work must not go on, stop it in your own code: have the controller watch for an error result that it didn't send and cancel the cycle.